**Q: How does League get coding work done overnight with Claude?**

It uses Swarm, an internal orchestration tool that League runs for larger builds and overnight autonomous coding sessions. In Swarm, a lead agent breaks the work down and spawns a team of agents that execute it in parallel through the night. An engineer reviews the results the next morning. Anthropic's case study on League is not consistent about Swarm's foundation: its summary describes Swarm as built on Claude Code, while the narrative describes it as built on the Claude Platform. Both descriptions agree that Swarm is League's own internal tool built on Claude.